`client.messages.stream()` in the Anthropic Python SDK accepts a `tools` list and streams the response to a tool-use request. Each tool definition has a `name`, a `description` and an `input_schema`. Looping over `stream.text_stream` yields the response text as it arrives.

```python
client = anthropic.Anthropic()

tools = [
    {
        "name": "get_weather",
        "description": "Get the current weather in a given location",
        "input_schema": {
            "type": "object",
            "properties": {"location": {"type": "string"}},
            "required": ["location"],
        },
    }
]

with client.messages.stream(
    model="claude-opus-5",
    max_tokens=1024,
    tools=tools,
    tool_choice={"type": "any"},
    messages=[
        {"role": "user", "content": "What is the weather like in San Francisco?"}
    ],
) as stream:
    for text in stream.text_stream:
        print(text, end="", flush=True)
```